Security topics show up in two places among the example intent categories for routing support tickets with Claude. A suspicious activity report, a data privacy inquiry or a request for security feature assistance is filed under security concerns. An urgent security issue instead sits beside critical system failures and time-sensitive problems in emergency support. Terms of service inquiries, legal documentation requests and regulatory compliance questions form a third example group, compliance and legal.